Recovering a stuck Claude Managed Agents (beta) session starts with the cause of the failure. When the agent's turn failed, the idle carried `retries_exhausted`, and the session has remained idle since, you first repair what went wrong. Two routes follow: a new `user.message`, or collecting the `result` of every workflow run (an execution of an agent-written multi-agent program) on your own. The event to consult for that cause is the `session.error` preceding the idle.